Before subscribing to a user's video, a Windows app built on the Zoom Video SDK needs to know whether that video is actually transmitting. The flag that answers this is `isOn`: true makes a subscription safe, and false calls for skipping the user or unsubscribing. A second flag, `hasSource`, is true when a camera is available and false for a user without one. Both belong to the struct `ZoomVideoSDKVideoStatus`, as documented by the partner-built Zoom plugin in anthropics/knowledge-work-plugins, whose example reads it from a video pipe:

```cpp
ZoomVideoSDKVideoStatus status = pipe->getVideoStatus();
if (status.isOn) {
    // NOW it's safe to subscribe
}
```